Keyless requests break quietly in SDKs for Claude API version `2026-10-21` if the code still targets `X-Api-Key`, because the key now travels elsewhere and goes out regardless. Python passes `extra_headers={"Authorization": omit}`. Ruby sets `"authorization"` to `nil` in `extra_headers:`. PHP sets `Authorization` to `null` in `extraHeaders`, or removes it in a middleware for the whole client. This strips an authentication token too. Go deletes the header with `option.WithHeaderDel`:

```go
client.Messages.New(ctx, params, option.WithHeaderDel("Authorization"))
```